Code execution and some flat fees don't belong to a model, yet they still show up when you group a Claude Enterprise Analytics API cost or usage report by `model`. Code that collects these unattributed rows has to recognize two markers. Before November 1, 2026 (UTC), some of them are labeled `model: "no-model"`; otherwise they have `model: null`, and `context_window` may be null as well. This Python check treats both alike:

```python
unattributed = row["model"] in (None, "no-model")
```